An engineering director has watched her teams speed up their coding with AI agents, and now pull requests seem to wait longer for a reviewer and nobody is sure who is responsible for what. She wants to hear how a company that builds such tools dealt with the same shift inside its own walls.

The Code with Claude session "Running an AI-native engineering org" addresses that question. It is given by Fiona Fung, Leader for Engineering and Product for Claude Code and Cowork. Fung walks through how the bottlenecks changed at Anthropic and names three of them: review, ownership and hiring. She also covers the norms that her organization rewrote to keep shipping. The director's two worries, review and ownership, are both among the session's stated topics.